The datapack-builder skill, part of Anthropic's Investment Banking plugin, builds financial data packs as Excel workbooks, and it hands the spreadsheet work to another skill. Near the top of its instructions, a line marked Important tells Claude: "Use the xlsx skill for all Excel file creation and manipulation throughout this workflow." The direction covers both making new workbook files and changing them, and it applies at every stage of building the data pack.